**`CLAUDE_CODE_SUBPROCESS_ENV_SCRUB` and `CLAUDE_CODE_SCRIPT_CAPS`**

`CLAUDE_CODE_SUBPROCESS_ENV_SCRUB` and `CLAUDE_CODE_SCRIPT_CAPS` are two environment variables covered by one changelog entry for Claude Code 2.1.98. With the first one set, that release added subprocess sandboxing with PID namespace isolation, on Linux. The second variable, added in the same version, limits how many script invocations a single session can make.